**A session that sits silent all afternoon**

Hana sent her first prompt after lunch, and at four o'clock the session still showed neither an answer nor an error. Her platform team had just pointed its Claude Code self-hosted environment (public beta, Team and Enterprise plans) at Google Cloud's Agent Platform, formerly Vertex AI. The runner hosts that execute the sessions sit behind an outbound firewall that nobody updated.

Sessions that send model requests to Amazon Bedrock or Agent Platform need the provider's endpoints allowed through the egress rules, meaning the rules that govern outbound traffic. When sessions can't reach those endpoints, Claude Code can keep retrying for hours before the session displays an error.

The network team adds the provider's endpoints to the allowed outbound destinations. `api.anthropic.com` stays on the list, because each session still sends its event stream there.